Lena, a student building a study helper in Python, already has a meaning-based search working over her lecture notes. She wants to add exact-word search for course codes but dreads writing adapter code for a second system with different method names.

If she follows Anthropic's Claude with Google Cloud's Vertex AI course, no adapter is needed. Its BM25 implementation, `BM25Index`, does lexical (exact-term) search and provides the same API as the course's semantic search system, which matches by meaning. Both have `add_document()` and `search()` methods:

```python
store = BM25Index()
for chunk in chunks:
    store.add_document({"content": chunk})
results = store.search("What happened with INC-2023-Q4-011?", 3)
```

Because the methods match, it is straightforward for her retrieval-augmented generation (RAG) pipeline, which retrieves text for Claude to answer from, to query both systems in parallel and combine their results into one set.